Turning on Smart Recording and Meeting Summary, stretching the `from` and `to` dates, shortening the search terms, and switching to the `recordings_list` tool are the remedies that the Zoom plugin for Claude suggests for one specific failure. They answer its usual causes: meetings for which AI Companion features were never enabled, a query or date window drawn too tightly, or a meeting that the recordings listing finds more easily. The failure in question is unhelpful semantic search results from the Zoom MCP server.